**Q: Checking my reading of the unanticipated problem wording in the template from Anthropic's clinical-trial-protocol skill: we don't need proof of causation, and harm isn't limited to physical injury. Correct?**

Correct on both points. `FDA-Clinical-Protocol-Template.md` in the anthropics/healthcare repository gives, as example text, the definition from the Office for Human Research Protections (OHRP). An event can be related or "possibly related" to participation in the research. "Possibly related" means there is a reasonable possibility that the incident, experience or outcome may have been caused by the procedures involved in the research. The harm named in the definition includes physical, psychological, economic or social harm.